Crispness and cohesion, not new material, are the goals when Claude polishes a canvas under Anthropic's instructions for visual art. More graphics are to be avoided, and adding a fun filter or refactoring a font is passed over in favor of thinking about how the composition already on the page can become more cohesive with the art. The polish must fully respect minimalism and the design philosophy that Claude wrote before making the piece. These refinement rules come from the canvas-design skill in the GitHub repository anthropics/skills.